**`user.custom_tool_result` as a code pattern**

`user.custom_tool_result` is the event type that an application uses in Claude Managed Agents (beta) to answer a call to one of its custom tools. The pattern has four keys. `type` names the event, `custom_tool_use_id` holds the ID of the tool use being answered, `content` is an array of blocks with the output, and `is_error` is a boolean, set to `false` in this successful example.

```json
{
  "type": "user.custom_tool_result",
  "custom_tool_use_id": "sevt_abc123",
  "content": [{ "type": "text", "text": "Result data" }],
  "is_error": false
}
```